**Keep tool definitions while a server tool is pending**

While a server tool call on the Claude API has no result block yet, the follow-up request must still define that tool. Resend the earlier `tools` array unchanged, and for an MCP tool resend the earlier `mcp_servers` too. Dropping the definition leads to the error `was found without a corresponding ... block`. Its ending identifies this case: `is not available after the last message`, or ``but no `<name>` tool was provided``, with a tool name like `web_search` in place of `<name>`.